A litigation paralegal with a very long set of documents wonders whether an AI model still reasons well when it is given nearly as much text as it can hold. Niko Grupen, Head of Applied AI at the legal AI company Harvey, addressed this in Anthropic's case study on Harvey. The context window is the amount of text a model can take in at once, measured in units called tokens. Grupen said: "The ability to effectively reason over a maximally-utilized context window remains a significant challenge, and Claude performs really well at upper token thresholds." His statement has two parts: a full window is still hard, and in Harvey's experience Claude handled that upper range well. The case study calls long-context reasoning critical for legal work involving extensive documents.